**Why the Claude API shows no span for your own tools**

When the model requests a tool that runs in your application, like a custom tool, the Claude API produces no OpenTelemetry tool span for that request. A span appears if a tool runner in the Anthropic SDK runs the tool, because the runner emits one. For application-defined tools, that SDK-only span is named `anthropic.custom_tool_use <tool>`, where `<tool>` stands for the tool's name.